In Claude Managed Agents, `$client->beta->agents->create` is the PHP SDK method that creates a persistent agent. An agent is the reusable object that carries the model, system prompt and tools. Because it persists, the method is called once, the returned ID is stored, and every later `$client->beta->sessions->create` call receives that same ID.

```php
// $storedAgentId was saved earlier from $agent->id
$session = $client->beta->sessions->create(
    agent: $storedAgentId,
    environmentID: $environment->id,
);
```